Server-side request forgery is the attack that the Claude Enterprise MCP tunnel proxy guards against by checking the addresses it connects to. Two shortcuts strip the guard away: allowing `0.0.0.0/0`, and using `disable_ip_validation`. Neither is the fix when `mcp-proxy` logs `IP validation failed` for an MCP server. A legitimate address, for instance from a Kubernetes Service range outside RFC 1918, goes into `upstream.allowed_ips`, and any other address should not be allowed. The check to leave enabled is called IP validation.